# Reasoning across a model switch

A conversation on the Claude Messages API carries text, tool calls and thinking blocks, which hold the model's earlier reasoning. Whether those blocks remain usable depends on which model wrote them, which model receives them and which account sends them.

Compatibility between Claude Fable 5.2 and recent Opus models runs one way, and the direction flips between Opus versions:

| Conversation moves | Earlier reasoning |
|---|---|
| Claude Opus 5.5 to Claude Fable 5.2 | Kept |
| Claude Fable 5.2 to Claude Opus 5.5 | Dropped |
| Claude Opus 5.6 to Claude Fable 5.2 | Dropped |
| Claude Fable 5.2 to Claude Opus 5.6 | Kept |

Neither drop raises an error. When Claude Opus 5.5 takes over from Claude Fable 5.2, the text and tool calls stay, the API strips the blocks before the model sees them, nothing is billed for them, and the request goes through. The first turn afterward costs more and takes longer. For a conversation begun on Claude Opus 5.6 that depends on its prior reasoning, the remedy is to let Claude Opus 5.6 finish it.

Fallback after a refusal is another switch: the fallback model is not given Claude Fable 5.2's thinking blocks.

Accounts matter as well. The API discards Claude Mythos 5.2 thinking blocks produced by a different account, so a stored conversation should be replayed through its original account or one linked to it. Within a Claude Mythos 5.2 conversation, every `thinking` block goes back unmodified on every turn, and that includes the empty ones.